Weekly merged changes per engineer show after the fact whether running several Claude Code sessions is working, provided the figure is read together with the rework rate found in PR history. Earlier signals are also available. One is how much of the day goes to steering sessions instead of waiting. Another is how many sessions an engineer has running at once with review quality still holding, a count taken from the OpenTelemetry export. These are the lagging and leading indicators that Anthropic's AI-native SDLC playbook (August 21, 2026) assigns to parallel sessions and subagents.